**Detecting reliably that a Claude fallback model served a turn**

Searching `content` for `fallback` blocks misses sticky turns, where the fallback model serves the turn and no such block appears. For a Messages API request with the beta `fallbacks` parameter, two conditions give the dependable answer. First, `stop_reason` differs from `"refusal"`, which rules out a fallback model that declined as well. Second, `usage.iterations` holds at least one `fallback_message` entry, as this `jq` test on the response JSON checks:

```bash
jq -e '[.usage.iterations[]? | select(.type == "fallback_message")] | length > 0'
```